# Missing egress allowlist or lingering plugins in Claude Desktop

Two symptoms point to ignored parent settings, the settings Claude Desktop supplies when it starts Claude Code. First, previously installed plugins from user-added marketplaces may still load although an administrator disabled those marketplaces in Claude Desktop's managed configuration. Second, the egress allowlist is absent from a Code tab session governed by a Claude apps gateway `cli` policy. Both can occur on a machine that lacks the `parentSettingsBehavior: "merge"` opt-in.